What has to change before the reference shopping or merchant agent fits your store, if no plugin does the work? It needs access to your services, which you provide by implementing its backend interface over them. It should lose the tools and prompt lines for systems you lack, and turning those systems off in the configuration flags removes them. It also needs your brand name, assistant name, and voice. Those three changes amount to adapting Claude for commerce, Anthropic's open-source blueprint, by hand instead of through its Claude Code plugin.